**If I put `pip` first in my Managed Agents `packages` block, it installs first, right? Also, is version syntax the same everywhere?**

No on both counts. In a Claude Managed Agents (beta) cloud environment, `packages` installs software before the agent uses the sandbox, and the package managers run alphabetically: apt, cargo, gem, go, npm, pip. That puts `pip` last. Versions can be pinned, and the notation varies:

- `apt`, system packages via apt-get: `"graphviz"`
- `cargo`, Rust: `"hyperfine@1.18.0"`
- `gem`, Ruby: `"rails:7.1.0"`
- `go`, Go modules: `"golang.org/x/tools/cmd/goimports@latest"`
- `npm`, Node.js: `"express@4.18.0"`
- `pip`, Python: `"sqlalchemy==2.0.30"`

Those six are the supported managers. Under `limited` networking, set `allow_package_managers` to `true` as well, or the request fails with a 400.